Escalation-flagger, a skill in the commercial-legal plugin of Anthropic's claude-for-legal repository, drafts a request to a contract approver that lays out three options. Each comes with one line of support, and the second includes the counter-language being proposed:

```markdown
**Options:**
1. **Accept** — [one line on why this might be okay]
2. **Push back with:** "[proposed counter-language]" — [one line on likely counterparty reaction]
3. **Walk** — [one line on whether that's realistic given the business context]
```